If no export has yet reached any part of the requested date range, the legacy Claude Enterprise usage report returns time buckets whose `results` lists are all empty, together with a null refresh timestamp. Otherwise that RFC 3339 timestamp marks the newest data refresh the request reads. It is set on page one and repeated through pagination, with one exception: a null on the first page need not repeat on later pages. The field is `data_refreshed_at` in the Claude API's `GET /v1/organizations/analytics/usage_report`, which needs the `read:analytics` scope.